**Q: Am I right that the Bubble Letter Generator plugin for Claude only makes outline letters for coloring in? I was hoping for something finished that I could hang up.**

No, coloring pages are only one of four forms. The Bubble Letter Generator plugin for Claude can produce bubble letters as a colored sign, in graffiti style, as a page to color in for each name, or as letters to cut out for a wall. For something finished, the colored sign is the closest match to what you describe. The coloring option works per name, so a list of names gives each name its own page. The cut-out option supplies letters meant to be cut out and put on a wall.